A small share of the tool calls made while a user talks to Claude in voice mode never arrives at the organization's AI security server, although prompts and the other tool calls do. When the server does deny a spoken request, the user typically gets a general error message as the call ends, with no display of the deny reason. Because of the gap in tool call coverage, a Claude Enterprise organization shouldn't rely on Inference hooks alone to control voice.